Many different rejections from the Claude Messages API share HTTP status 400, so the status alone cannot separate an oversized image from a missing user profile. A client calling `POST /v1/messages` tells them apart by reading the specific code in the response body, which is the value of `error.details.error_code`. Error handling should also cover the general HTTP errors, which every method is able to return.